**Glossary: four Claude API mechanisms that keep tokens out of context**

**Tool search with `defer_loading`.** Rarely-used tools are marked with `defer_loading`, and their definitions load only when needed. The break-even point is roughly 10K tokens of tool schemas, a size that MCP servers reach fast. With fewer schema tokens than that, the search step is overhead. Measuring the saving has a catch: the token-counting endpoint rejects server tools. Send the request with `max_tokens: 1` and read the billed input from it, bearing in mind that this is a real model call with a small charge.

**Files API plus code execution.** A large table or artifact is mounted as a file instead of being inlined in the prompt. The model computes over it in the sandbox, and the answer alone enters context. If the task has nothing to extract or compute, the round-trip to the sandbox just adds tokens. Sandbox container time is also billed by the hour once a free allowance is used up.

**Dynamic filtering.** This capability of the web fetch tool keeps a fetched page's boilerplate from reaching the context.

**Programmatic tool calling.** A chain of tool calls is run from code, and only the filtered result is passed into context. It fits chains whose intermediate results don't matter. The feature's documentation reports that agentic search benchmarks used 24% fewer input tokens with it and reached a higher score.

*Telling them apart.* Each mechanism holds back a different kind of material: tool search defers definitions, the Files API with code execution holds back raw data, dynamic filtering drops page boilerplate, and programmatic tool calling withholds intermediate tool results. Deferring context can cost the model extra discovery turns, so a smaller prefix doesn't guarantee a cheaper task, and each change needs checking against an eval.